Which organization applies when customers and employees are split across two of them on Claude Models on Google Cloud (Anthropic managed) or Claude Platform on AWS? The one that serves customers does. Getting the internal one covered is a matter of contacting the account team, not of opening Anthropic's Verification Portal from that internal organization. Both answers refer to Enterprise Frontier Safeguards (EFS), which remains in beta.